A quick prompt fix sent straight to the API can block a team's next sync in Claude Managed Agents (beta). The situation arises when the agent's definition is kept in a file under CLI management and someone calls `POST /v1/agents/{id}` anyway. Because that update was made outside the files, the sync command refuses to run the next time. For a file-managed agent, the fix belongs in the agent's file, followed by another run of `ant apply`.